A theater ticket concierge has gone quiet in the middle of a customer's request, after reporting an error about its web lookup configuration. The on-call developer wants to save that conversation and stop the problem from recurring.

In Claude Managed Agents (beta, header `managed-agents-2026-04-01`), a session rechecks its `web_search` or `web_fetch` settings when it first initializes the tool. A setting that has become invalid produces a `session.error` event, and the session returns to `idle` without retrying. Recovery has three steps:

1. Update the session's tools with the corrected setting, for example a repaired `allowed_domains` list.
2. Apply the same correction to the agent, so that new sessions begin with the fixed configuration.
3. Send a new `user.message` to continue the stalled session.

The first and third steps rescue this customer's conversation. The second covers sessions that start later.